**Q: We've got several things talking to MCP servers: a deploy pipeline, a nightly job, and an app our staff sign in to. Which of them should use client credentials?**

The pipeline and the nightly job fit; the staff app depends on who authorizes access. The OAuth Client Credentials extension for the Model Context Protocol (MCP) suits four situations:

- Background services that call MCP tools on a schedule or in response to events, with no user present.
- CI/CD pipelines that invoke MCP servers in automated build, test or deployment workflows.
- Server-to-server integrations between two backend systems with no end user.
- Daemon processes or long-running workers that need persistent access to MCP resources.

When a human user should explicitly authorize access, as your staff might, use the standard MCP authorization flow instead.